To keep a Claude Managed Agents session from spending past a fixed amount, the beta Sessions API compares the session's tracked list cost with a limit named `max_list_cost`. When the cost reaches the limit, no new model requests are issued by that session. Budget amounts are counted in cents: "500" is $5. This hard ceiling is the `BetaManagedAgentsBudgetLimit` object.